A developer productivity manager's two-week trial of Claude apps gateway on AWS is over, and she asks an engineer to remove everything. He edits one setting, runs the destroy command, and it refuses.

In the Terraform module at `examples/gateway/aws/terraform` of anthropics/claude-code, `deletion_protection` defaults to true and guards the RDS database and the ALB (the load balancer) against accidental deletion. Tearing down a trial takes three steps. He sets `deletion_protection = false`, then runs:

```bash
terraform apply
terraform destroy
```

The apply in the middle is the step that he missed. It records the new value on RDS and the ALB and flips RDS to `skip_final_snapshot`. The provider checks the value in Terraform state, not in the config, so without that apply the destroy still refuses.